**Reference: where a setting lives in the ip-legal practice profile**

The IP Counsel plugin (ip-legal) in Anthropic's claude-for-legal repository keeps a user's settings in a practice profile. Its `/ip-legal:customize` skill, which edits that profile, lists the contents in eleven groups. In order, they are Company / who you are, IP practice profile, Risk posture, People, Portfolio, Brand protection, Enforcement posture, Clearance and FTO, OSS review, Workflow, and Integrations. FTO stands for freedom to operate, and OSS for open source software. The entries below describe the second through seventh groups.

- **IP practice profile** records which IP types are in scope, out of patent, trademark, copyright, trade secret and design. It also holds the practice orientation: prosecution, transactions, enforcement or in-house portfolio.
- **Risk posture** takes one of three values, conservative, middle or aggressive, and describes what each means for clearance thresholds, FTO opinions and cease-and-desist escalation.
- **People** names IP counsel, outside firms by IP type, the enforcement escalation chain and the invention committee.
- **Portfolio** lists patent families, trademark classes, key marks, countries of registration and watch services.
- **Brand protection** sets the enforcement posture on marketplace takedowns, domain squatters and parody / fair use calls.
- **Enforcement posture** says when to send a cease-and-desist letter (C&D), when a cure letter and when to file suit, and it gives escalation triggers by infringement type.

Several of these groups touch enforcement from different sides. The escalation chain is a People setting, escalation triggers by infringement type are an Enforcement posture setting, and the stance toward domain squatters belongs to Brand protection.